Volunteer shifts at a charity marathon are laid out in a file that Claude generated, and the organizers' Ruby tool has that file's ID. The race director wants a copy in the event's shared folder by morning.

The Claude Files API covers this through `client.files.download` in the Anthropic Ruby SDK. The code downloads by ID, calls `read` on the result, and writes the bytes with `File.binwrite`, which writes in binary mode:

```ruby
path = "exports/volunteer-shifts.csv"
File.binwrite(path, client.files.download(file_id).read)
```

`file_id` is the ID of the generated file. The destination deserves care: the tool should pick `path` itself, as it does above, rather than reusing the name that comes with the file. The Files API is out of beta, so this call carries no beta header, and it requires SDK version 1.64.0 or later.